Ngozi, a department coordinator, wants to email whoever started each of her group's Claude projects. The developer helping her finds addresses for most, but a few projects come back with no creator at all.

In the Claude Compliance API, creator information is in the project's `user` field, which is an object or null. The object has two strings: `id`, the user identifier (a tagged ID), and `email_address`, the user's email address.

The field is null in two circumstances: the creator's account has been deleted, or the creator is no longer a member of an organization the key may read. A null does not say which of the two applies. The developer's code should test `user` for null before reading `email_address`, and Ngozi gets no creator address from this field for those projects.